**`CLAUDE_CODE_CLIENT_CERT` and `CLAUDE_CODE_CLIENT_KEY` in Claude Desktop on 3P**

`CLAUDE_CODE_CLIENT_CERT` and `CLAUDE_CODE_CLIENT_KEY` hold the absolute paths of the PEM certificate and key when a Claude Desktop on third-party (3P) gateway requires mutual TLS (mTLS). They go in `env` of Claude Code managed settings and apply to every user of the device. On macOS, the file is `/Library/Application Support/ClaudeCode/managed-settings.json`:

```json
{
  "env": {
    "CLAUDE_CODE_CLIENT_CERT": "/path/to/client-cert.pem",
    "CLAUDE_CODE_CLIENT_KEY": "/path/to/client-key.pem"
  },
  "parentSettingsBehavior": "merge"
}
```

Include `parentSettingsBehavior` in a device's first managed settings, or they can replace Claude Desktop's policy, including the sandbox. In existing settings, leave that key as it is.